The `/capacity-plan` skill in Anthropic's Operations plugin (knowledge-work-plugins repository) asks the user for four inputs. The first is team size and roles, meaning who is on the team. The second is current workload, either uploaded from a project tracker or described. The third is upcoming work for the next quarter. The last is constraints, such as budget, hiring timeline and skill requirements.